# How to Ship a Preserved-Thinking Fix Without Breaking Live Conversations

Preserved thinking on the Claude API (Claude Fable 5.2, Claude Mythos 5.2, Claude Fable 5.1, Claude Mythos 5.1, Opus 5.5+, Sonnet 5.5+ and Claude Haiku 5.5) ties each `thinking` block to the `system` prompt, `tools` and messages before it. These steps cover deploying a cleanup to an agent with a small, fixed tool set and no tool search tool.

1. **Separate running conversations from new ones.** A fix that touches `system`, `tools` or the opening message is an edit in its own right. Conversations already under way should continue with the values from their last successful request.

2. **Build the tool array up front for new conversations.** Because the set is small and fixed, put every tool in `tools` before the first request. Add `defer_loading: true` to those that may not be ready, store the array exactly as sent, and replay that stored copy each time.

3. **Route added files by trust.** When the agent adds file content to the conversation, a file that the user expects Claude to follow may go in a user message. Stored memory, files that other people can edit, and other text the user would not expect Claude to trust go in a `tool_result` and nowhere else.

4. **Limit re-rendering to deliberate boundaries.** The system prompt is rendered again when a new conversation starts, when the user invokes a reset, or on a request after compaction that sends no thinking blocks.

5. **Record each boundary in the logs.** A declared boundary tells anyone comparing consecutive requests that the changed prompt was intended, so the difference is not investigated as a bug.